`us-docker.pkg.dev/anthropic-public-registry/images/mcp-proxy` is the container image for the proxy in the MCP tunnels quickstart on Claude Platform. MCP tunnels are in research preview and give Claude a path to a private MCP server. The Compose service `mcp-proxy` runs this image with two volumes, each marked `:ro` for read-only. The first places the host's `./config/mcp-proxy.yaml` at `/etc/mcp-gateway/config.yaml`. The second mounts `./data`, which holds the TLS certificate and key, at `/data`.

```yaml
  mcp-proxy:
    image: us-docker.pkg.dev/anthropic-public-registry/images/mcp-proxy@sha256:d243d30642d39857a0579e465cb3b9bf3ae7c1141e83143bb6856777a31467a5
    volumes:
      - ./config/mcp-proxy.yaml:/etc/mcp-gateway/config.yaml:ro
      - ./data:/data:ro
    restart: unless-stopped
```